**Does building dashboards use up plan limits?**

Asking Claude to show weekly signups split by plan, or to turn revenue numbers into a data story, is treated like any other work with Claude for usage purposes. It counts against the limits that come with a person's Pro, Max, Ultra, Team, or Enterprise plan. The feature behind these requests is Claude Data, which connects to a data warehouse or another app and builds results from the queries Claude writes.